**Keeping context between Cowork sessions**

Losing context between Cowork sessions is the problem addressed by one plugin in the Claude marketplace. That plugin's listing says it recalls past decisions, file changes, insights and errors automatically, "so you never lose context between sessions." The feature on offer is persistent memory, carried from one Cowork session into the next, and the plugin that provides it is named Cowork Memory.